# Questions and answers on scope and enforcement: Anthropic SDK for Rust Code of Conduct

These answers describe the CODE_OF_CONDUCT.md file in anthropics/anthropic-sdk-rust, the GitHub repository of the Anthropic SDK for Rust.

**Does it cover a comment on a pull request?**
Yes. The Code of Conduct applies to all project spaces, and it names issues, pull requests and discussions. Any other communication channels associated with the project are covered too.

**Does it apply outside the project's own channels?**
It does when an individual is representing the project in public spaces.

**Where do reports go?**
Anyone who experiences or witnesses unacceptable behavior is told to contact opensource@anthropic.com. According to the document, every report will be reviewed promptly and confidentially.

**What can happen to someone who violates it?**
Three consequences are listed. The participant may be warned, temporarily banned, or permanently removed from project participation.

**Who decides the consequence?**
The project maintainers make that determination.

**Are maintainers exempt?**
No. The document says that maintainers "who do not follow or enforce this Code of Conduct may face the same consequences." A maintainer can therefore be warned, temporarily banned or permanently removed for breaking the rules, and also for failing to enforce them.

**Where did the text come from?**
Its attribution states that it is adapted from version 2.1 of the Contributor Covenant.